# Questions developers ask about consistent responses from the Claude API

**My responses vary in shape from call to call. What can a prompt do about it?**
Prompting offers four levers: state the exact output format, prefill the response where the model allows it, constrain the output with examples, and ground the answers in retrieval.

**I need JSON that matches a schema. Which of those levers applies?**
None of them is the first choice. Structured outputs is the feature to use for schema-following JSON. Prompting techniques are the fallback when the task calls for more flexibility than a schema allows.

**What does "prefilling" mean?**
The developer begins the `Assistant` turn with the wanted format instead of leaving that turn for Claude to start. On models that support it, this has two effects: the friendly preamble is bypassed, and the structure that the developer began is enforced.

**Can I prefill on any Claude model?**
No. Prefilling is unsupported on Claude 4.6 and later models, and it is also unsupported on Claude Mythos Preview.

**I am targeting one of those models and still want a fixed structure. What replaces the prefill?**
Either structured outputs, provided that the chosen model supports it, or system prompt instructions that describe the format. Schema-bound JSON points toward the first, and other formats can be described with the second.

**Are prefilling and specifying a format the same technique?**
They are separate. A format specification is written in the prompt and describes the output. A prefill occupies the `Assistant` turn and is the literal start of the output. The restriction for Claude 4.6 and later models and Claude Mythos Preview concerns the prefill.